**I deleted my SSH connection in Claude Desktop on Windows and added it again, hoping it would switch to OpenSSH. It still uses the built-in client. Did I miss a step?**

You didn't miss anything, because that approach can't work. Removing a connection and adding it back at the same address doesn't move the host from Claude Desktop's built-in SSH client to the OpenSSH client. Editing the saved connection doesn't move it either.

The switch is made with the `sshTransport` setting. On a Windows device that has a usable OpenSSH client, setting it to `system-openssh` and completing one successful connection ends the rule that keeps previously used hosts on the built-in client.